The microsoft-ads component of the Claude marketplace plugin Microsoft Ads by Markifact is for working with Microsoft Advertising (Bing Ads) through Markifact. Markifact lists uses for it that include Microsoft Ads reports, account audits, search terms and negatives, keyword research, Google Ads imports and recommendations. It is one of two components in the plugin, the other being getting-started.